**Which values do I have to pass to the Enterprise Frontier Safeguards Terraform file, and which can I skip?**

The Enterprise Frontier Safeguards (EFS) file for an Amazon S3 bucket, `customer-bucket-setup.tf`, has six variables. Three have no default, so you supply them: `bucket_name`, `organization_id` and `region`. The other three have defaults:

- `user_profile_id`: empty (required in practice when the bucket is for one customer of a company that offers Claude to its own customers)
- `transcripts_expiry_days`: 28
- `review_expiry_days`: 2555

Apply only the file that the Claude Console gives you. Anthropic's published documentation copy exists for reading and must never be deployed, since `o-xxxxxxxxxx` stands in there for Anthropic's AWS organization ID.